**Square and Stripe payout amounts are net**

Square and Stripe both deduct their fees before they pay out, as the settlements reference of the month-end-prep skill in Anthropic's Small Business plugin notes. Square's `amount_money.amount` and Stripe's `amount` are therefore net figures, in cents. When these payouts are matched against QuickBooks, the comparison is with the net bank deposit and not with the gross sale total.